Shared skills in Claude, meaning skills a creator has shared with colleagues on a Team or Enterprise plan, are view-only. Recipients can enable and use a shared skill, but they can't edit its contents. When the owner updates the skill, recipients automatically get the new version at next use. The owner can remove someone's access at any time, and access is removed automatically if the recipient leaves the organization.